People who deploy an experimental extension for organizing Model Context Protocol (MCP) primitives are asked to share their experiences, since that feedback helps decide which features and changes are prioritized. Real-world reports also supply the basis for documenting the trade-offs between approaches. Recording trade-offs in this way, and deliberately not seeking early consensus, is how the MCP Progressive Disclosure Working Group operates.